The same Python service that drafts replies for a bike-rental shop runs on a developer's laptop and on a server. Right now the secret is typed into `app.py` and edited by hand before each deploy.

That edit is unnecessary. A Developer API key, the secret created in the Claude Console and sent with each request, is picked up automatically: the Claude SDKs and the Claude CLI look for it in the `ANTHROPIC_API_KEY` environment variable. On the laptop, setting that variable is enough, and the Python client needs no argument. On the server, where the key lives in a secrets manager, the code can load it and hand it to the constructor as `api_key`.

```python
client = Anthropic()  # reads ANTHROPIC_API_KEY
# Or pass a key that you load from a secrets manager:
# client = Anthropic(api_key=key_from_your_secrets_manager)
```

Either route keeps the key out of the file, and keys belong outside source control.